Drivers' rosters at a regional bus operator must not be rewritten by Claude. The developer's filter blocks a call only when the tool name and the server group both match, and it raises an exception on any name it has never met.

Both choices need changing for Inference hooks, the Claude Enterprise-only feature that asks an organization's AI security server for an allow or deny verdict on tool calls. Deny as soon as a single value matches, because a rule that requires several matches lets the call through whenever one differs or is missing. Unfamiliar names are also normal, so pick a verdict for calls that no rule covers.

```python
DENY_UNMATCHED = True  # the operator's choice

def should_deny(block):
    info = block["tool_info"]
    if block.get("tool_name") == "edit_roster" or info.get("toolset_name") == "rosters":
        return True
    return DENY_UNMATCHED
```

The tool and group names in this Python sketch are the operator's own.